# Reporting binder designs: the binder-gauntlet dossier

The binder-gauntlet skill in Anthropic's life-sciences GitHub repository helps design and check de novo miniprotein binders, small proteins designed from scratch to bind a target. Its dossier template describes a report in two parts: a markdown dossier and a CSV of per-design numbers.

Three rules govern the writing. The intended reader is a reviewer who did not watch the work. Numbers for controls appear beside numbers for designs. Every section closes by stating what it does NOT establish.

The markdown dossier has ten sections, numbered from zero:

- 0: Summary
- 1: Binding evidence beyond the objective
- 2: Function
- 3: Specificity and species cross-reactivity
- 4: Robustness
- 5: Native context
- 6: Developability
- 7: Interface metrics
- 8: Candidates set aside
- 9: Not checked, and why

The Summary runs 5–8 lines. It states how many designs pass the consensus rule that the author fixed in advance, gives the controls' scores, counts the candidates set aside and names the commonest reason, lists the two or three developability flags that recur, and says what was not checked.

The CSV holds one row per design. Its first column is the binder sequence, which lets rows be joined to whatever table lists the designs. Each further column holds one reported quantity, with a self-explanatory name and units in the header, such as `af2ig_ipae_mean`, `monomer_rmsd_A` or `net_charge_pH7.4`. Controls are added as extra rows, and a `role` column labels each row as design, positive_control, scramble or decoy.